The library marketplace is the default destination of `POST /v1/organizations/plugins` in the Claude Enterprise Plugins API. It is used whenever `marketplace_id` is omitted, and it is created on first use. A naming rule applies there: if one of the plugin's skills has the same name as an organization skill, the request fails with `409` and `skill_name_taken`. Rename the skill in the plugin, or remove the organization skill in claude.ai, and upload again.